A contractor has inherited a C++ Windows app that already joins Zoom meetings, and she cannot find which object is supposed to start a recording. The Windows local recording guide in the partner-built Zoom plugin (anthropics/knowledge-work-plugins) shows that recording in the Zoom Meeting SDK belongs to a separate controller that the meeting service hands out. Calling `GetMeetingRecordingController()` on `IMeetingService` returns an `IMeetingRecordingController`, the interface that holds the recording methods. The guide's example stores the pointer and stops if it comes back null:

```cpp
IMeetingRecordingController* g_recordController = nullptr;

void initializeRecording(IMeetingService* meetingService) {
    g_recordController = meetingService->GetMeetingRecordingController();
    if (!g_recordController) {
        std::cerr << "Failed to get recording controller" << std::endl;
        return;
    }
}
```

With the controller in hand, she can attach a listener and start recording.